Mei handles operations for a landscaping company and is checking a HubSpot export. She can see on screen when each contact was last touched, but she cannot find the underlying field that holds that date.

The HubSpot reference in the lead-triage skill, part of Anthropic's small-business plugin, says the contact field HubSpot labels "Last Activity Date" is `notes_last_updated`. It also warns that there is no `hs_last_activity_date` on the contact object and says not to look for one.

The skill uses `notes_last_updated` for its recency penalty, which is subtracted from a lead's composite score. Activity less than 24 hours ago subtracts 25, 1–3 days ago subtracts 10, 4–7 days ago subtracts 5, and more than 7 days ago subtracts nothing.